A climbing gym's membership app has two entry points that use Claude accounts: the main login, where members approve ongoing access, and a quick identity check at a front-desk tablet, which doesn't ask for it. The developer plans to discard a member's saved refresh token after each tablet check, assuming it has gone stale.

He should keep it. Under signing in with Claude, which is in beta, approving offline access (letting the app keep its access) makes a sign-in connection, the lasting link between app and Claude account. The tokens from that sign-in and from every refresh belong to the connection. When the same member later signs in without offline access, the connection and its tokens don't change, so the tablet check doesn't end the saved refresh token. A later sign-in with offline access is the case that ends earlier tokens.